**Change access** and **Configure access** are Google Admin console actions that replace configuring a new app when allowing the Claude Console for Claude Models on Google Cloud (Anthropic managed). **Change access** is for an app already listed under **Configured apps**: point to the app and click it. **Configure access** is for when someone requested access: click **Apps pending review**, point to the app, and click it. Either way, make the same **Scope** and **Access to Google data** choices as for a new app.